The no-paste rule in Sign in with Claude (beta) covers every app that waits for a sign-in's result. Such an app must never accept the callback's URL, or a code taken from the callback, as pasted input from anyone. It holds on both routes: when the app runs the sign-in itself, and when it opens the developer's own login page. A CLI used over SSH follows the rule by having the user forward the port of the local redirect URI.